**Modeling the response of a Skill upload**

Henrik develops software for a furniture retailer. After uploading product-description guidelines to Claude, he has been dumping the raw reply into a log file. Now he wants a proper typed record and needs the list of fields.

The Claude API's `POST /v1/skills` returns a Skill object, the record of a Skill created from uploaded files. It has seven fields. `type` is always `"skill"`, and `id` is the unique identifier. `created_at` and `updated_at` are ISO 8601 date-time timestamps. `display_name` is the readable label, `latest_version_id` names the newest Skill Version, and `source` says where the Skill comes from.

```json
{
  "id": "skill_01JAbcdefghijklmnopqrstuvw",
  "created_at": "2024-10-30T23:58:27.427722Z",
  "display_name": "display_name",
  "latest_version_id": "latest_version_id",
  "source": {
    "type": "custom"
  },
  "type": "skill",
  "updated_at": "2024-10-30T23:58:27.427722Z"
}
```

Henrik parses the two timestamps as dates and models `source` as a nested object.